When Claude Desktop on 3P with Amazon Bedrock does not connect and its log holds an error naming absent `inferenceBedrockSso*` keys, the configuration for in-app AWS sign-in is incomplete. All four keys are needed, and the fix is to add the ones the error names; the app stays disconnected until then. A partial set is rejected as invalid in this way when `inferenceCredentialKind` has the value `interactive`.